**Reply to a colleague comparing the Foundry hosting options**

Hi Dana,

You asked whether choosing Microsoft Foundry (hosted on Azure) over Microsoft Foundry (hosted on Anthropic) changes anything for fallback credit. As a reminder, that is the beta Messages API feature where a refused request returns a token, and a retry on another model sends it so that content the first model read from its cache is billed at the cache read price instead of the write price.

The header logic needs no branch. Microsoft Foundry has a single set of beta header choices: `fallback-credit-2026-07-01`, `server-side-fallback-2026-07-01`, `fallback-credit-2026-06-01` or `server-side-fallback-2026-06-01`.

Models are where the offerings part ways:

| Model family | Hosted on Azure | Hosted on Anthropic |
| --- | --- | --- |
| Claude Opus | 5.5, 5 | 5.6, 5.5, 5 |
| Claude Sonnet | 5.6, 5.5 | 5.6, 5.5 |
| Claude Fable | none | 5.2, 5.1, 5 |
| Claude Mythos | none | 5.2, 5.1 |

That is four models against ten. Hosted on Azure, you have Claude Opus 5.5, Claude Opus 5, Claude Sonnet 5.6 and Claude Sonnet 5.5, all with beta status. The six you would give up are Claude Fable 5.2, Claude Fable 5.1, Claude Fable 5, Claude Mythos 5.2, Claude Mythos 5.1 and Claude Opus 5.6.

Your draft plan names Claude Fable 5.1, which only the Anthropic-hosted offering of the two lists for this feature. Either pick that offering or rework the plan around the four Azure-hosted models.

Best,
Ravi